**I'm new to private equity and keep hearing about "levers". What ways of growing revenue does Anthropic's value-creation-plan skill actually cover?**

A lever is an action expected to raise the value of an acquired company. The `value-creation-plan` skill in the anthropics/financial-services repository lists five for revenue growth:

- **Organic growth**: price increases, volume growth and market expansion.
- **Cross-sell / upsell**: selling new products to existing customers.
- **New market entry**: geographic expansion, new verticals and new channels.
- **Sales force effectiveness**: hiring reps, improving conversion and shortening the cycle.
- **M&A / add-ons**: bolt-on acquisitions that add revenue and capabilities.

These belong to the skill's second step, where all levers are mapped to an EBITDA bridge, the walk from current to target EBITDA, over the hold period.